# What a Binder Gauntlet run produces

The `binder-gauntlet` skill for Claude Code, published in Anthropic's `anthropics/life-sciences` GitHub marketplace, supports the design and checking of de novo miniprotein binders, small binding proteins designed from scratch. It contributes validation and developability checks that steer selection while the run is in progress. Its guide begins with one target domain that has a public structure and ends with a shortlist ready for design review. A run has two products.

**The design panel** holds about 30 designs, each 50 to 120 residues long. For every design the panel gives the sequence, a model of the designed complex, the site it targets with the reason that site was chosen, and a structural-cluster label. It also gives interface-confidence scores from at least two structure-prediction programs and a check that those programs agree on the pose.

**The validation dossier** supplies the context for reading the panel. It repeats the same screen on known binders and non-binders of the target, and it shows a developability profile of every design against reference proteins. It records the candidates that were set aside and why, and it lists what was not checked. Each number can be traced to the program that produced it, after which the shortlist can go to the people who will express and assay it.

These outputs assume a trained reader. The guide addresses protein engineers, computational biologists and structural biologists in discovery groups who already know what a binder campaign involves, and it does not teach protein design. A user should be able to read a protein structure, interpret ipTM, pLDDT and interface predicted-aligned-error scores (measures of a predictor's confidence), and judge the result, since a confident prediction does not prove that a design binds.